A QA engineer named Priya types prompts into Claude Code on a Windows machine. Whenever she fixes a typo with Backspace, the entire last word vanishes, so she has started retyping words from scratch.

Her terminal is sending `^H` when she presses plain Backspace. On Windows, Claude Code reads that signal as Ctrl+Backspace, the delete-previous-word key, unless `TERM_PROGRAM` is `mintty` or `TERM` is `cygwin`. An environment variable corrects the mismatch:

```
CLAUDE_CODE_BS_AS_CTRL_BACKSPACE=0
```

With the variable set to `0`, Backspace removes one character per press. Ctrl+H does the same thing, erasing one character each time. The value `1` serves the opposite case: a macOS or Linux terminal that sends `^H` for Ctrl+Backspace, which otherwise erases only one character in Claude Code.